Whether you act for yourself or for a business makes no difference to which terms cover your use of the Claude API. It might seem that an agreement with "commercial" in its title would reach only companies, but individual users of the API are subject to it too. In both cases, company representative or private individual, the terms that apply are the Commercial Terms of Service from Anthropic.